Medallion, which automates provider credentialing, licensing, and payer enrollment, historically relied on a small group of in-house healthcare domain experts for answers to payer-rules questions. Anthropic's September 14, 2026 article "How healthcare organizations use Claude Tag" says that this arrangement created an ongoing human bottleneck for core product development decisions, since engineers needed those answers before they could build a process into the product.